**Filters on List Connector Requests**

List Connector Requests (`GET /v1/organizations/connector_requests`) in the Claude API's Connectors API, in beta for Claude Enterprise organizations only, takes three optional array filters. `actor_ids[]` keeps only the Connector Requests that the given members asked for, using user IDs prefixed `user_`, at most 100. `directory_connector_ids[]` keeps only those for the given directory connectors, using IDs prefixed `mcpd_`, at most 100. `status[]` accepts `approved`, `denied` or `pending`, and omitting it returns all statuses. The filters combine. A Connector Request groups members' requests for one connector in claude.ai's directory.